An audit of an astronomy-club observing assistant on Claude Fable 5.2 turns up two ways it alters old turns. Saving messages through the app's own types loses detail by accident. Rewriting the system prompt with tonight's date is intentional, since the model needs it.

Both break preserved thinking, where the Claude API invalidates `thinking` blocks that follow any change to the system prompt, tools or earlier messages. They get different treatment. Accidental edits, like the lossy round trip, are removed. Deliberate edits are converted to append-only forms, the same shapes Anthropic's own agent products use: the prompt is rendered once and stored, and a new date arrives as an appended message.

Not every deliberate edit converts freely. Compaction that summarizes older turns while keeping recent ones verbatim, or that swaps in a background summary, has no append-only client-side form without the `compact-2026-09-04` beta.